When a design system lands in Claude from standalone Claude Design without being shared organization-wide, it can still be shared afterward by an Owner or Primary Owner. An Owner who is not its creator needs an invitation before doing so. The person who created the design system gives that invitation at the highest access level, using the Share dialog.